Post-op medications and other subtle details can slip through on complex cases, so one experienced abstractor now double-checks her work with an AI tool that she first doubted would meet her expectations. Her health system abstracts NSQIP cases, and her feedback to product and engineering staff helped shape the tool into one she trusts. She says it enhances her judgment and does not replace it. The tool, as Anthropic's case study recounts, is Lighthouse, Carta Healthcare's platform built on Claude.